**We plan to ship a "refine this result" prompt box, then update our classification at the next review. Is that order OK?**

Reverse it. Classify the offering again before the change ships. Letting people edit or extend a result by prompting is one of the changes that calls for a new look at whether a Claude offering is promptable (open-ended instructions and output) or non-promptable (one or both reliably limited). The others are:

* Adding a chat box, a custom instructions field, or an API
* Showing Claude's output where you used to show only your own data
* Accepting a new kind of content, such as links or file uploads

The timing matters because, under Enterprise Frontier Safeguards (EFS) or zero data retention (ZDR) on certain models, the classification sets which of your own customers the offering can serve.